**Q: Do I have to hand-write golden answers to grade a preserved-thinking fix? That sounds slow.**

Only if golden outputs are your cheapest option. A minimal eval for fixes to preserved thinking on the Claude API (where models like Claude Sonnet 5.5 invalidate thinking blocks after a history edit) judges each conversation by whatever costs least for the workload: a diff against golden outputs, a short rubric, or an automated checker. Apply it to a frozen set of 20-30 real conversations. You also need a runner that replays one configuration and prints the pass rate beside the break share, which is the share of conversations that lost thinking. The eval has three arms, and you get them approved as one budget.